**I remember `/agents` in Claude Code opening a menu where I could set up subagents. Now it only prints a message. Is my install broken?**

Your install is fine; the command behaves differently by version. On Claude Code v2.1.197 and earlier, `/agents` opens an interactive interface for creating and managing subagent configurations. On later versions it prints a reminder that points you to two other routes.

The first route is to ask Claude to create or manage subagents, the helpers to which Claude delegates side tasks. The second is to edit the files yourself in `.claude/agents/` or `~/.claude/agents/`.